The `claude-cli://` handler, which lets deep links open Claude Code in a terminal, gets registered with the operating system on macOS, Linux and Windows by either of two actions. One is sending anything to an interactive `claude` session, such as a message or `/help`. The other is starting Claude Code in agent view, for example with `claude agents`, in a folder you have trusted. An interactive session that is started but never sent anything leaves the handler unregistered.